**Smallest possible declaration for browser use on the Claude API?**

A single entry in the request's `tools` array:

```json
{"type": "browser_toolset_20260801"}
```

Leave out `name`. User-defined tools require a name, a description and an input schema, but the browser toolset entry has no `name` field. You also don't send a beta header for it. That one entry covers the toolset's member tools, the individual actions such as `navigate`, `read_page` and `screenshot` that Claude calls and your application executes in its own browser. The tool runs on Claude Opus 4.8 and later, Sonnet 5 and later, Haiku 5.5, and Fable and Mythos models, and Managed Agents doesn't offer it.